Not all work with Claude calls for a client SDK or a framework library. Writing a shell script, or working interactively at a command line, is the job of Anthropic's `ant` CLI. Managing Claude Platform resources as code in a declarative style, with workspaces and agents as examples, is the job of Anthropic's Terraform provider, named `anthropics/anthropic`. Both are official tooling, and with client SDKs and libraries they complete Anthropic's four kinds.